**Header checklist after a blanket `404` from Claude Tag**

If reads and writes alike come back as `404` from the Claude Tag API (beta, Claude Enterprise only), compare the cURL command with this list:

```text
x-api-key: <your key>
anthropic-version: 2026-10-21
content-type: application/json
anthropic-beta: experimental-claude-tag-2026-10-21
```

The `content-type` line applies to requests with a JSON body, and the other three apply to all requests. The last line explains the symptom: the API responds to every request as if the endpoint weren't there when the `anthropic-beta` header is missing.